# Design note: managed keys that Claude Code drops when invalid

Many keys in Claude Code managed settings, the policy an organization deploys to developers' machines, fail closed: an invalid value reads as a restrictive one. `crossSessionInbound` is a clear case. When its value is invalid, Claude Code uses `refuse`, the most restrictive option, so inbound cross-session messages are turned away until the value is corrected, and the developer sees a warning.

Deny lists work differently. Failing closed on `deniedMcpServers` would mean denying every server, including ones the policy never named, so Claude Code drops a wholly invalid value with a warning. `deniedModels` is also dropped with a warning when wholly invalid, and it blocks no models until someone fixes it. If the damage is limited to one entry, that entry is stripped and the rest of the list is enforced; for `deniedModels`, that means a non-string entry.

`blockedMarketplaces` follows the same reasoning from Claude Code v2.1.277. A wholly invalid value is dropped with a warning, because blocking all marketplaces would reach sources the policy never mentioned. One invalid entry is stripped while the others apply. There is also a third case: an entry that parses but can never match, such as a `hostPattern` regex that doesn't compile, is kept with a warning. It blocks nothing until fixed, yet marketplace restrictions remain active. Versions before v2.1.277 drop the entire key if its value or any one entry is invalid.

The version keys `requiredMinimumVersion` and `requiredMaximumVersion` are also dropped when invalid. They fail open by design, so an invalid value is never enforced.

An administrator can see each invalid entry, with its source and field, by running `claude doctor` on the machine.